Starting a local stdio server on your own computer is not something Claude does through this MCP (Model Context Protocol) testing integration; what it reaches instead are the hosted resources of an MCPJam project. That limit belongs to the MCPJam connector, whose Claude marketplace listing puts it as follows: "This connector accesses hosted project resources; it does not launch local stdio servers on your computer."